**What's the "CEO method" at Audience Strategies? Does it mean an executive signs off on the AI's work?**

The letters don't refer to a chief executive. At Audience Strategies, CEO stands for Check, Edit, and Own, and the team applies those three steps to every piece of AI-generated content. The company uses Claude to help research and write the annual "State of Electronic Music" report with the Night Time Industries Association, and the method keeps responsibility for the result with the team. Founder David Boyle put it this way in Anthropic's case study: "We stand by everything in the report. If there's a mistake, that's on us, not on AI."